**Reading one turn's main-loop tokens in a multi-turn Agent SDK call**

An app that feeds many user turns through one `query()` call is using the Claude Agent SDK's streaming input mode, and it receives a separate result message after each turn. To see what the main agent loop consumed in a particular turn, it reads that result's `usage` field. Earlier turns aren't carried forward into the value, and tokens spent by subagents during the turn are missing from it too. The scope is the same whether the app is written in TypeScript or Python.